**Q: Zoom RTMS bot. What has to be in place before any meeting starts?**

Two things, according to the setup phase of Pattern 4 (REST API + RTMS) in the Zoom plugin for Claude, found in anthropics/knowledge-work-plugins. RTMS is Zoom's channel for real-time media and events from a specific meeting.

First, configure a webhook subscription for the `meeting.rtms_started` event. A webhook is an HTTP event that Zoom sends to your server's endpoint, and this one is the signal your code waits for before it connects to the RTMS WebSocket. Second, deploy the bot infrastructure. The plugin's guide, "Retrieve Meeting Details and Subscribe to Events", places both steps ahead of the runtime phase, in which the bot fetches meeting details and receives media.